**Q: I keep typing things like "a signups chart" into Claude Data, and the results are kind of generic. Am I asking wrong?**

Your prompt names a chart but doesn't say what you're trying to learn. Claude Data works better when you state the question behind the chart. Compare "a signups chart" with "How do this month's signups by channel compare with last month's?" The second version gets you further: it gives the time periods, the breakdown, and the comparison you care about. Location helps as well. If the data lives in a specific table or app, name that table or app in your request to Claude.